The "not yours" default in the Claude Platform Plugins API decides unclear cases when you check whether a failed upload was stored. It applies when the version's `release_notes` is `null` and you needed it for the comparison, and it applies when any other reason keeps you from telling who made the object. In either case, treat the plugin or version as not yours. After Create a version, that means sending the upload again if no newer version qualifies, even though two identical versions may result.